**Q: Here's my usual week: a request lands in my inbox, I write it up, run some numbers, then make slides. If I use Claude in each Microsoft app, do I have to brief it from scratch every time I switch?**

No. Claude holds on to the context of your conversation when you move among Claude for Outlook, Claude for Word, Claude for Excel, and Claude for PowerPoint, so a single conversation runs through all four apps. Anthropic's own example is close to your week: triage an email in Outlook, draft the memo in Word, build the analysis in Excel, and turn it into a deck in PowerPoint "without explaining the work again."